Claude Code and the Claude Agent SDK pick their active profile the same way the Anthropic SDK does: `$ANTHROPIC_PROFILE` first, then the contents of `active_config` in the configuration directory, then the name `default`. A profile is a named configuration file, and one configured for Workload Identity Federation therefore authenticates both tools. No additional setup is needed for them.